**I'm building an admin page for the Skills my team uploaded, but `xlsx` and other Anthropic ones keep showing up. Is that a bug?**

That's expected. In the Claude API's Python SDK, `client.skills.list()` returns every Agent Skill available to the workspace, which covers both Anthropic's pre-built Skills and your custom uploads. Each item exposes `id`, `display_name` and `source.type`. The `source` parameter filters by skill type, so pass `source="custom"` to get only your own:

```python
client = anthropic.Anthropic()

# Pre-built and custom Skills
for skill in client.skills.list():
    print(f"{skill.id}: {skill.display_name} (source: {skill.source.type})")

# Custom Skills only
custom_skills = client.skills.list(source="custom")
```

Custom Skills are workspace-wide, so the filtered list includes those uploaded by anyone else in the same workspace.